A general counsel's company is issuing shares to a new investor, and the board will approve it in writing. He wonders whether a polished draft adapted from an earlier document is enough.

The scope warning of the written-consent skill, part of the corporate-legal plugin in anthropics/claude-for-legal, addresses this directly: "For major one-off actions, outside counsel review is prudent regardless of what this skill produces." Its list covers M&A transactions (asset purchases, stock purchases, mergers, investments), financing rounds, equity issuances to new investors, change-of-control provisions, dissolution or winding down, and material real estate transactions. It also includes any action that will be scrutinized in a subsequent due diligence process.

His share issuance is on that list. The skill is designed for day-to-day consents with direct precedents, so its advice for this action is outside counsel review.